**Q: I'm wiring up Claude Opus 5.6 on both Claude Platform on AWS and Google Cloud. Do I need an `anthropic.` prefix on either?**

Neither takes one. Prefixed strings such as `global.anthropic.claude-opus-5-6` are Amazon Bedrock IDs, and Claude Platform on AWS does not use that style. It uses Claude API model IDs, so you send `claude-opus-5-6`; where the Claude API has an alias for a model, Claude Platform on AWS uses the dateless form. On Google Cloud, both offerings, Claude Models on Google Cloud (Google managed) and Claude Models on Google Cloud (Anthropic managed), use the Claude API IDs for the latest models, so `claude-opus-5-6` applies there too.